A developer is building an appointment assistant for a physiotherapy clinic. The booking function breaks whenever the session length arrives as the text `"30"` instead of the number `30`. Since the assistant works with patient details, she wonders whether she can enforce argument types at all.

Strict tool use on Claude Platform addresses the type problem: setting `strict: true` on a tool definition makes Claude's inputs follow the tool's JSON Schema. The feature is HIPAA eligible, on one condition. Protected health information (PHI) must not be included in tool schema definitions.

She keeps the schema generic, as in this Python tool definition:

```python
tool = {
    "name": "book_session",
    "strict": True,
    "input_schema": {
        "type": "object",
        "properties": {
            "date": {"type": "string", "format": "date"},
            "minutes": {"type": "integer", "enum": [30, 45, 60]},
        },
        "required": ["date", "minutes"],
        "additionalProperties": False,
    },
}
```

Patient details belong in the message content, meaning prompts and responses.